**Is Claude prompt caching ZDR eligible? Any fine print?**

It is. Prompt caching on the Claude API is eligible for ZDR (zero data retention) in both forms: automatic caching, where `cache_control` sits at the top level of the request, and explicit caching, where `cache_control` is placed on individual content blocks.

As for the fine print, Anthropic does not store the raw text of your prompts or of Claude's responses, with these exceptions: when a model's own data retention requirements apply, and where storage is needed to comply with law or to combat misuse. Restrictions apply to Covered Models, so check whether the model you call has retention requirements of its own.